**Worked Example: Getting Unstuck From a Vague Goal**

This hypothetical case follows the Intuition Pumps workflow in the scientific-problem-selection skill of Anthropic's Bio-Research plugin. An intuition pump is a systematic prompt for generating research ideas.

*Starting point.* A researcher says, "I want to do impactful work in cell engineering." The skill uses this exact sentence to illustrate the trap named Too Few Fixed Parameters and says that it leads to paralysis. Since constraints engender creativity, the skill's resolution is to fix one parameter at a time, and its self-check asks whether the user has at least one concrete constraint. The researcher fixes one: the project will study a dynamic process in cells that are asynchronous.

*Generating an idea.* Intuition Pump #5, "Pick a New Axis," fits that constraint. It notes that time is almost always the x-axis for dynamic processes and asks which non-temporal coordinate could reveal new biology. The skill's own example is to use "infection progression" markers in place of time so that asynchronous cells can be monitored. The researcher drafts an idea built on a non-temporal axis.

*Resisting it.* Committing now would be the trap called Jumping on the First Idea. The skill cautions that confirmation bias sets in quickly and asks for skepticism instead of reverence: treat the new idea like a leech trying to steal one's time and look for the warts. The researcher therefore develops several ideas in parallel to comparison shop, until at least 3-5 alternative approaches have been critically evaluated.

*Checking scope.* In Phase 4, Literature Integration, the skill tells Claude to ask for 2-3 key questions or gaps the idea addresses and for what to search in PubMed. The purpose is to confirm that the scope is appropriate and that the idea hasn't been thoroughly explored.